**Checkly MCP in the Claude marketplace**

Checkly MCP is the official MCP (Model Context Protocol) server from Checkly. An MCP server offers a set of named tools that an agent can call. The Claude marketplace lists this one as the "Checkly" plugin, with the identifier checkly-mcp, and sums up its purpose in one line: "Access and manage your monitors, tests, alerts, and status pages." The listing page has an "Add to Claude" link.

According to the listing, the server allows seven kinds of things to be inspected: checks, test sessions, Rocky root cause analysis, result assets, status pages, incidents and account context.

The listing also gives guidance on when to use it. The server is meant for cases in which an agent needs live Checkly account context, check status, check results, test sessions, root cause analyses, result assets, status pages, incidents or account environment variables. The guidance names one action alongside those data needs, which is triggering existing checks.

Root cause analysis appears in both descriptions, once under the name "Rocky root cause analysis" and once as "root cause analyses". Two of the 24 listed tools carry the term in their names:

- `get-root-cause-analysis`
- `get-error-group-root-cause-analyses`

The first name is singular. The second is plural and refers to an error group. The remaining 22 tools cover check results and performance, test sessions, status pages and incidents, and the Checkly account.